**I'm adding a chat panel to my Zoom Video SDK web app. I'm fairly sure the chat client only handles text and I'd have to build file sharing myself. Is that so?**

No, files are covered. In the Zoom Video SDK for Web, `ChatClient` offers `sendFile(file, receiverId)` for sending a file and `downloadFile(fileUrl, options)` for downloading one. Messages go out through `send(message)`, which reaches everyone, or `sendToUser(userId, message)`, which targets one user. Two chat events report activity: `chat-on-message` fires when a message is received and carries a `ChatMessage`, while `chat-privilege-change` fires when the chat privilege changes and carries `{chatPrivilege}`.